**`fallbacks` and the bill: two runs, two sets of rates**

`fallbacks`, the beta Claude Messages API parameter that re-runs a declined Claude Fable 5.2 request on another model, has a billing rule for each run. A decline that comes mid-stream is charged at normal rates. The rescue run is charged at the rates of the fallback model itself, so `"fallbacks": [{"model": "claude-opus-4-8"}]` means Claude Opus 4.8 pricing for the rescue. A decline that occurs before any output is a further case, which Anthropic addresses under "How refusals are billed" on platform.claude.com.